**How can I see from my side that Anthropic is really using my key after I attach it to a workspace?**

Look in your cloud provider's audit log. After a customer-managed encryption key (CMEK) attached to a Claude Platform workspace takes effect, Anthropic's calls to that key show up there. The **Workspace settings updated.** message appears when you confirm the attachment, while the log entries depend on the key having taken effect.

With Google Cloud KMS, the records go to Cloud Logging, and they need a setting that is off by default. Turn on Cloud KMS Data Access audit logs, both Data Read and Data Write, so that Anthropic's use of the key is recorded. If the log is empty, check that setting.